# Design note: separate controls that can stop an action in Claude Tag

A report that "Claude blocked my request" in a Slack channel can come from different controls in Claude Tag. They are configured in different places, so an admin needs to know which one acted.

**Deny-by-default networking.** A channel session has no outbound access to a host unless it is granted. For traffic through Agent Proxy, the grant comes from a connector or allowed domain that applies to the channel, or from the network access setting of the environment that the scope's sessions run on. Anything else is blocked by Agent Proxy. Claude describes this as a host that isn't allowed, a blocked network request, or a page it can't fetch.

**Blocked domains.** An allowed host can still be refused. For commands Claude runs in the sandbox, a blocked domain can reject the request. Such entries carry a **Blocked** badge under **What's in it** on the page of a bundle (a grouping of access items) that applies to the channel, and the entry's menu offers **Edit** and **Remove**.

**The permission checker.** Channel sessions and routines run in auto mode, meaning that Claude's permission checker reviews each action and can stop it. Claude reports this as a permission check blocking an action. The checker depends on Claude Sonnet 5 even when the session or routine runs on another model.

That dependency has a consequence on the Enterprise plan, where an admin can turn a model off for the entire organization. With Claude Sonnet 5 off, the checker blocks actions it would otherwise allow, including external API calls in channel threads and routine runs. The exception is an action named by an auto mode allow rule, which still runs.